**Troubleshooting: `speed: "fast"` behaves differently after the switch to Claude Opus 5.6**

The `speed: "fast"` setting asks for fast mode. After a model change to `claude-opus-5-6`, it can cause either of two problems.

**Problem 1: requests return an error.**

*Cause.* Fast mode isn't available for that request, and Claude Opus 5.6 returns an error for the setting in that case. Availability should be checked ahead of the switch. Claude Models on Google Cloud (Anthropic managed) and Claude Models on Google Cloud (Google managed) both have fast mode for this model.

*Fix.* Code that came from Claude Opus 5.5 or Claude Opus 5 can either use Claude Opus 5.5 or run the request at standard speed.

**Problem 2: requests succeed at premium prices after a move from Claude Opus 4.6.**

*Cause.* Claude Opus 4.6 can take `speed: "fast"` and serve the request at standard speed, so the setting may still be in the code. Where Claude Opus 5.6 has fast mode, those same requests are billed at premium prices. Where it doesn't, they fail as in Problem 1.

*Fix.* Remove the setting to remain at standard speed.

**Removing the setting.** In the Messages API, delete `speed` (`Speed` in the C# and Go SDKs), and delete the `fast-mode-2026-02-01` beta header if it is being sent. The body then looks like this:

```json
{
  "model": "claude-opus-5-6",
  "max_tokens": 4096,
  "messages": [{ "role": "user", "content": "..." }]
}
```

For an agent in Claude Managed Agents, delete `speed` from the agent's `model` object.